**Matching export timing to audit and eDiscovery horizons**

*Experienced with log pipelines, less so with the Claude Compliance API. When our horizons outrun the platform's retention, what gets exported, and when?*

Make two comparisons.

First, compare your audit or legal-hold horizon with 6 years. If it is longer for activity metadata or local session transcripts (sessions on users' machines), export Activity Feed pages and local session transcripts to your own archive as you ingest them.

Second, compare your eDiscovery horizon with your organization's claude.ai content-retention policy. If the policy is the shorter of the two, export chat and file content before the retention window expires, because the Compliance API can't return content that retention has already removed.

Local transcripts may expire before 6 years under a finite custom retention period or HIPAA readiness (30 days).